**Q: I've heard you can get JSON out of Claude by defining tools. So I add a few tools, ask nicely for JSON formatting, and it picks one?**

That misses the key setup. The Claude Cookbook guide "Retrieval augmented generation" (July 2, 2024, written for Claude 3-era models) has a reference answer with three requirements for JSON output through tool use. First, provide a single tool, not several. Second, set the `tool_choice` parameter to explicitly instruct the model to use that tool. Third, write the tool's name and description from the model's perspective. In the guide's recorded evaluation, Claude 3.5 Sonnet as judge marked an answer incorrect because it offered general JSON formatting guidance and omitted all three points.